**Briefing: two common mistakes about joining Zoom meetings**

*Subject.* The Zoom plugin for Claude, which a partner built and which lives in Anthropic's knowledge-work-plugins repository on GitHub, includes a use-case guide named "Meeting Links vs Embedding (REST `join_url` vs Meeting SDK)". Here `join_url` means the meeting link in Zoom's REST API, and the Meeting SDK is what developers use to embed a meeting inside an app.

*Why the guide exists.* It regards the difference between links and embedding as a frequent point of confusion. Typical requests that it groups under this heading are "Join meeting via API", "Can I use the `join_url` inside Meeting SDK?" and "Generate Zoom Meeting URLs server-side".

*First mistake.* The guide warns against "Treating REST `join_url` as a way to join via SDK." This corresponds closely to the question about using `join_url` inside the Meeting SDK. A design that assumes the meeting link is how a user joins through the SDK contains an error that the guide identifies as common.

*Second mistake.* Developers also commonly expect a Zoom API endpoint to "join a user to a meeting", and the guide lists that expectation as a mistake as well. The request "Join meeting via API" is worded in much the same way.

*Related files.* For more detail, the guide links to `../../rest-api/concepts/meeting-urls-and-sdk-joining.md`, `../../meeting-sdk/SKILL.md` and `embed-meetings.md`. Those paths are relative to the guide's own file, `partner-built/zoom-plugin/skills/general/use-cases/meeting-links-vs-embedding.md`.